**Q: So in the reg-gap-analysis skill from Anthropic's claude-for-legal repository, a citation I pasted in myself is labeled differently from one pulled off Westlaw, and those labels stay in the document?**

Yes to both. In this AI Governance plugin skill, citations retrieved by a research tool keep their source tag: `[Westlaw]`, `[EUR-Lex]`, `[regulator site]` or the MCP tool name. Citations from web search stay `[web search — verify]`, and those the user supplied stay `[user provided]`. Citations from model knowledge get one of three tiers: `[settled]`, `[verify]` or `[verify-pinpoint]`. Claude is told never to strip or collapse the tags. The skill's rationale is that tiering surfaces the real verification work, because "a reader who verifies everything verifies nothing."